The Zoom Video SDK for Web is event-driven and asynchronous, according to the architecture guide in the partner-built Zoom plugin. Event-driven means that an app registers handlers with `client.on()` and renders participant videos when the events arrive. The guide also states that all SDK operations are async and should be called with `await`. Both points appear in this handler, where `stream` comes from `client.getMediaStream()`:

```javascript
client.on('peer-video-state-change', async (payload) => {
  if (payload.action === 'Start') {
    const element = await stream.attachVideo(payload.userId, VideoQuality.Video_360P);
    container.appendChild(element);
  } else {
    await stream.detachVideo(payload.userId);
  }
});
```